A recruiting-software company regards its candidate-screening prompts as its main asset. A large employer that licenses the product has offered to host the safety-data bucket in its own cloud account. The company's developer is trying to move sensitive wording between the system prompt and user messages to hide it from the employer.

Enterprise Frontier Safeguards (EFS) on Claude Platform has a simpler answer: a platform that needs to keep its prompts from a customer should hold the bucket itself. When the customer holds it, their team can read Transcripts (readable copies of prompts and responses) and Safety Cases, which show part of the platform's text. Text added to user messages appears in Transcripts, and a customer who holds the bucket and sends requests might infer the system prompt even with no Safety Case. The recruiting company should decline the offer and hold the bucket.